The inventory lookup finished in the Go service of a hardware wholesaler, but the answer, "318 units in stock", is sitting in a variable and the agent has not seen it. The developer needs a way to hand it back.

In Claude Managed Agents (beta), the output of a custom tool (one that the application runs itself) goes back as a session event. The Anthropic Go SDK sends it with `client.Beta.Sessions.Events.Send`, filling the `OfUserCustomToolResult` variant. This step comes only after checking the call's `evaluated_permission`: an `ask` is confirmed before the tool runs, and a `deny` is neither run nor answered.

```go
_, err = client.Beta.Sessions.Events.Send(ctx, session.ID, anthropic.BetaSessionEventSendParams{
    Events: []anthropic.BetaManagedAgentsEventParamsUnion{{
        OfUserCustomToolResult: &anthropic.BetaManagedAgentsUserCustomToolResultEventParams{
            CustomToolUseID: "sevt_abc123", // the agent.custom_tool_use event's ID
            Content: []anthropic.BetaManagedAgentsUserCustomToolResultEventParamsContentUnion{{
                OfText: &anthropic.BetaManagedAgentsTextBlockParam{Text: "318 units in stock."},
            }},
        },
    }},
})
if err != nil {
    panic(err)
}
```